**`Unsupported regex feature in pattern field: ...` explained**

`Unsupported regex feature in pattern field: ...` means that a strict tool's `pattern` relies on a regex feature that strict mode in the Claude API cannot compile. A strict tool is one defined with `strict: true`. Examples of such features are a backreference, a word boundary and a large `{n,m}` range; the list is illustrative rather than complete. Simplifying the pattern resolves the error.